**Q: I thought Claude Code always used Haiku for small jobs like naming sessions. Our gateway exposes the Bedrock format and I see no Haiku calls. Why?**

Haiku isn't the default background model for that connection. When Claude Code talks to a gateway in the Amazon Bedrock format or the format of Google Cloud's Agent Platform, background tasks such as generating session titles run on the default Sonnet model, or on the main model once one has been selected. This holds unless a model is pinned for that work. To choose the background model yourself, set `ANTHROPIC_DEFAULT_HAIKU_MODEL`, and Claude Code uses the model it names for background tasks instead.